**Q: Our firm has both Orion Connect and Envestnet connected. In what order does alts-brief gather things?**

Anthropic's alts-brief skill, in the Claude for Financial Advisors plugin, treats the two books differently. The alts book is a defined route, so every alts read goes out. The liquid book becomes a question when Claude's tool search finds tools for more than one of Orion Connect, Envestnet and Addepar, as in your case. The order is then fixed:

1. The alts reads identify the household, and any `IDENTITY MISMATCH` is settled first.
2. Claude asks the advisor once which platform is the book of record for the liquid book and IPS target.
3. Step 2's read, the liquid-book pull, is dispatched to that platform only.